A project in Claude brings together files that get used repeatedly and instructions Claude should follow each time. Every chat started inside the project uses both, so nothing has to be attached or explained again. In sales, a project suits any work that relies on the same files and instructions, such as a territory, a key account, a product line, or renewals.